A founder who handles her own sales wonders how Claude would know what her business sells when it writes a pitch, and whether she will have to keep explaining it.

The compose-outreach skill in the Common Room plugin calls this information "company context": what the user's company sells and who it sells to (its ICP). The skill tells Claude to load it only when a step needs fit, ICP or positioning, and not for plain lookups.

Claude checks `Me.company` first, which gives the company's name, domains and a summary. If that is empty, Claude looks the company up as an Organization and then searches the web. If neither helps, it asks the user once per session. The founder would therefore be asked only after the other routes fail, and not repeatedly. When the context is available, Claude grounds the value bridge of its drafts in her product and positioning.